# Briefing for reviewers of Zoom RTMS code

**Reference document.** The partner-built Zoom plugin in anthropics/knowledge-work-plugins ships an RTMS runbook for Zoom's backend-first media ingestion. The runbook describes itself as an operational convention, recommended but not required as a skill file. It names `SKILL.md` as the agent-skill standard entrypoint and adds that `SKILL.md` doubles as a navigation convention in larger skill docs.

**Identifiers.** Verify that the code reads the ID field belonging to its Zoom product. The runbook assigns `session_id` to the Video SDK and `meeting_uuid` to both Meetings and Webinars. In addition, `rtms_stream_id`, taken from the payload, supplies the stream context. A mix-up among ID fields is, by the runbook's account, a common reason for a broken handshake or signature.

**Media handling.** The runbook sets three expectations for subscription and gating. The media types that the service requests should line up with its processing path. Packets that arrive for an inactive session should be rejected or ignored. A pipeline status endpoint should be exposed so the pipeline can be observed. The stated aim is to prevent packets from being processed silently when the RTMS lifecycle is not active.

**Two bug reports to recognize.** When a team reports that no media arrives at all, the runbook's fast decision tree suggests that a lifecycle event was never received or that the webhook route is wrong. When a team reports duplicate streams, the tree offers two other suspects: a webhook response that was delayed, or the absence of an active-session guard.